**The Update button after a SAML certificate rotation**

In the SAML single sign-on section of Claude for Government, **Update** is the button that a tenant administrator clicks after replacing the contents of the **IdP metadata XML** field. It is needed whenever the identity provider rotates its signing certificate. The administrator downloads the new metadata XML from the provider, pastes it into the field, and clicks **Update**. Saving a new single sign-on configuration takes effect immediately for everyone, the administrator included, so **Test sign-in** is the way to check the connection afterward.